A freelance web designer embeds Zoom video in a client's responsive page, and the picture changes shape as the column gets wider or narrower. She wants the box to keep widescreen proportions.

The HD video resolution guide in the partner-built Zoom plugin for Claude (anthropics/knowledge-work-plugins repository) holds a 16:9 aspect ratio with plain CSS:

```css
.video-container {
  position: relative;
  width: 100%;
  padding-bottom: 56.25%; /* 16:9 aspect ratio */
}

.video-container canvas,
.video-container video {
  position: absolute;
  top: 0;
  left: 0;
  width: 100%;
  height: 100%;
}
```

The container is relatively positioned and full width, and its `padding-bottom: 56.25%` produces the 16:9 shape. The inner `canvas` or `video` element is absolutely positioned at top 0 and left 0, filling the container at 100% width and height.